**Q: How do I turn on customer-entered OAuth credentials for my Claude connector? Email `directory@anthropic.com`?**

The address for this one is `mcp-review@anthropic.com`. The flow is `custom_connection`, or credentials entered at connection time, in which Claude shows each customer a form asking for the OAuth client to use. Your email should state:

* which fields you need, such as **OAuth client ID** and **OAuth client secret**
* whether each field is required
* the page each field should link to

`directory@anthropic.com` handles other matters, such as switching a published listing to Anthropic-held client credentials. `custom_connection` requires that each customer can create an OAuth client in your product.